**Q: I'm reading through the prior-auth skill in Anthropic's healthcare repo before we try it. Does it spell out anything Claude is specifically told not to do during a review?**

It does. The Prior Authorization Review Skill (`prior-auth-review-skill`, in the anthropics/healthcare GitHub repository) helps health insurance payers review prior authorization requests, and it names five mistakes for Claude to avoid:

1. Generating fake data when MCP queries fail. MCP connectors are the skill's lookup tools for provider, diagnosis code and coverage policy data.
2. Skipping prerequisite checks.
3. Overwriting existing files without checking.
4. Proceeding when the current subskill had errors. The workflow has two subskills, Intake & Assessment and Decision & Notification.
5. Calling the ICD-10 MCP, the connector that validates diagnosis codes, multiple times for the same codes.